# Math figures on a Design artboard and in a Claude Doc, compared

In Anthropic's `k12-lesson-differentiation` skill (k12-teacher-skills repository), a figure that must be exact, with ticks on the lines, labels that don't collide and true size on paper, is not drawn by hand in HTML. Claude writes and runs a short Python script each time. The script uses matplotlib if the sandbox has it, and plain SVG written from the standard library if not. Matplotlib writes both formats that the skill needs:

```python
fig.savefig("figure.svg")
fig.savefig("figure.png")
```

The destination decides which file is used. A Design artboard is one printed page on the lesson's Design canvas.

| | Design artboard | Claude Doc |
|---|---|---|
| Format | SVG | PNG |
| How it is placed | As an `<svg>` element on the artboard | As an uploaded picture, not pasted SVG |
| Warning | Not rendered past the page's limits, where content is cut off | An uploaded SVG drops out of the Doc's Word and PDF exports |

The remaining rules hold for either destination. A figure is sized in inches, through `figsize` or at 96 px per inch in SVG, so that it prints at true size. It is drawn once and reused wherever it appears. It is black on white so that it photocopies.

The skill names the figures worth drawing this way: coordinate planes, number lines, grid or dot paper, bar and line charts, fraction bars, clock faces, labelled shapes, circles and angles. Grid cells are square and no smaller than a quarter inch, which means a range of −8 to 8 needs about 4 inches. A number line that students mark spans most of the page's width, and any figure that students plot or mark on is left blank.